**After Claude Code edits my files, do I still have to hop over to a terminal to commit and run tests?**

*I figured it only touches source code, and all the git stuff is on me.*

That assumption sells it short. Claude Code can handle routine development tasks, including staging and committing changes to git, running tests, and managing dependencies. Instead of switching between your editor and your terminal, you ask Claude to do them. For example:

```
> Run the tests, then stage and commit the changes
```

Handing over these chores lets you keep your attention on the bigger picture of the project while Claude takes care of the routine steps.